**Q: Writing an internal onboarding note. How does Anthropic's first-party tooling for the Claude API break down?**

It comes in four kinds:

- **CLI:** `ant`, a command-line tool for shell scripting and interactive use.
- **Client SDKs:** general-purpose Messages API clients for Python, TypeScript, C#, Go, Java, PHP, Ruby, and Rust (Rust is in beta).
- **Terraform provider:** `anthropics/anthropic`, which manages Claude Platform resources such as workspaces and agents as code.
- **Libraries and integrations:** packages and compatibility layers that expose Claude inside another framework's API surface instead of through the Messages API directly.

One point worth putting in your note is that the last category is not interchangeable with the client SDKs, because those libraries are not general-purpose Messages API clients.